**Numbers for deciding whether to add workers**

*Hi all! Before I pay for more machines for our self-hosted Claude Managed Agents setup, I'd love some data on the backlog. Is there anything to read it from?*

Yes, the environment's queue statistics. In the Python SDK:

```python
stats = client.beta.environments.work.stats(environment_id)
```

From a terminal, the command is `ant beta:environments:work stats`. The result has the type `work_queue_stats` and four fields: `depth`, `pending`, `oldest_queued_at` and `workers_polling`.

This is a control-plane call under the `managed-agents-2026-04-01` beta header, and it uses your API key (`x-api-key`), not the environment key. Your laptop or a separate monitoring machine is a suitable place to run it. The worker host is not, since the organization-scoped key would be exposed to agent tool calls there.